The founder of a small game studio has a cluttered diagram workspace with duplicates, misplaced items and comments from teammates, and he wants to know whether Claude can help tidy it. For a Whimsical workspace, the Whimsical plugin in the Claude marketplace lists tools that match this housekeeping. Its resource tools and comment tools are:

```
get_resources, create_resource, copy_resource,
move_resource, update_resource, delete_resource

get_comments, edit_comment
```

The six resource tools cover getting, creating, copying, moving, updating and deleting, as their names show. The two comment tools are `get_comments` and `edit_comment`, and the plugin's listing says users can respond to comments without leaving their conversation with Claude. He connects his Whimsical account and describes the cleanup he wants.